Model support for prompt caching covers every active Claude model. That holds for both ways of enabling it in the Messages API: automatic caching, which uses one `cache_control` field at the top level of the request, and explicit cache breakpoints, which put `cache_control` on individual content blocks. The one restriction concerns a platform, not a model: Amazon Bedrock (`bedrock-runtime`) rejects the top-level field with a 400 error, so requests there use explicit breakpoints.